**What lets Claude search from a chat in Claude Desktop on 3P**

Searching the web from a conversation relies on one of two things in Claude Desktop on third-party (3P): the inference provider, or a configured search server. An administrator who knows how tasks handle search approvals already knows the rules here, since web search in Chat follows them. The available search options are also shared, and are identical across Chat, tasks and Code sessions.